Global routing from a TypeScript application on Amazon Bedrock (`bedrock-runtime`) needs a model ID that starts with `global.` and a Bedrock-specific client. Claude Opus 4.6, like other models numbered 4.6 or lower, can return a 400 error when sent API version `2026-10-21`, the latest SDK's default, so `npm install @anthropic-ai/bedrock-sdk@0` installs the last major version before it; keep that version pinned. The client class is `AnthropicBedrock`:

```typescript
import AnthropicBedrock from "@anthropic-ai/bedrock-sdk";

const client = new AnthropicBedrock({ awsRegion: "us-west-2" });

const reply = await client.messages.create({
  model: "global.anthropic.claude-opus-4-6-v1",
  max_tokens: 256,
  messages: [{ role: "user", content: "Name three prime numbers." }]
});
```